Two owner questions accompany any existing eval set in `/claude-api build-eval`, the workflow for evaluating Claude-powered apps. The first is whether the inputs are still representative of real traffic. The second is where the expected outputs came from: written by a human, verified by a human, or produced by a model, and in that case which model. The workflow asks the app's owner directly and does not infer either answer.